**If my bank used Inscribe, would I notice anything as an applicant?**

According to Anthropic's case study on Inscribe, end users get faster application processing and potentially greater access to financial services. The access benefit is stated as a possibility, with the word "potentially." Inscribe's tools are Claude-powered AI Risk Agents that automate fraud detection, document verification, and risk analysis for banks and fintechs. The case study also describes an indirect effect: with less manual review to carry out, financial institutions can offer more cost-effective products and improved customer experiences.